A logistics software company sells a route-exception analyzer that some customers want deployed on AWS, others on Google Cloud, and others on Microsoft's platform. The lead developer needs to know whether Claude's step of reasoning before answering is available everywhere the product runs.

That feature is thinking, and its status on Claude Platform is stable on each of these: the Claude API, Amazon Bedrock, Amazon Bedrock (bedrock-runtime), Claude Platform on AWS, Claude Models on Google Cloud (both Anthropic managed and Google managed), and Microsoft Foundry. All three deployment targets are covered.

He also has to choose a supported model; the list includes `claude-opus-5-5`, `claude-sonnet-5-5` and `claude-haiku-5-5`. Thinking is eligible for zero data retention (ZDR), with restrictions that apply to the models designated as Covered Models.